A reference component list, such as a `component-inventory.md` file, gives Claude its starting point in a pattern consistency audit in Claude Cowork. The user places the list in the working folder, the folder that Claude reads from and writes the audit to. Claude begins with the components on that list and then checks the live product for what has drifted.